`retry-after` and `authorization` share the status "fully supported" in Anthropic's OpenAI SDK compatibility layer, the feature through which an official OpenAI SDK talks to the Claude API. Code that sets or reads either header directly can keep using these names after the base URL changes to `https://api.anthropic.com/v1/`. The credential does change: the OpenAI key is replaced by a Developer API key from the Claude Console. Other OpenAI headers fare differently, and `openai-version`, for example, is not returned.